On Monday, hobbyist modeler Jonas got Claude talking to his Blender scene. On Tuesday he opened both programs again, and Claude could not reach the scene. He assumed the installation had broken and was about to redo everything.

Reinstalling is probably unnecessary. Setup of the Blender connector, which links Claude Desktop to an open Blender scene, has two parts that are done once: adding the connector in Claude Desktop, and installing an add-on inside Blender so that the two programs can communicate. A third step recurs, because the connection has to be started from inside Blender each time he works. Jonas should open his project, go to Edit > Preferences > Add-ons, find the BlenderMCP tab, and enable it or click 'start MCP server'.